**Filling in form fields with the Claude browser toolset**

Ticking a checkbox, choosing an entry in a select, or setting the contents of an input or textarea is done by a single browser action in the Claude Messages API. Checkboxes are set with a boolean. For selects, either the option's value or its text identifies the choice. The action that assigns these form values appears in a tool use block with `toolset_name: "browser"` under the name `form_input`, and its arguments have the type `BrowserFormInputInput`.